**Q: My tracker titles and my TASKS.md entries are worded a bit differently. I assume `/productivity:update` needs exact matches, so it'll treat them all as new tasks?**

No. The productivity plugin's `update` skill (anthropics/knowledge-work-plugins) matches titles fuzzily, which handles minor wording differences. It gives Claude four cases when comparing external tasks with `TASKS.md`:

- An external task missing from `TASKS.md`: offer to add it.
- An external task already there, matched by title: skip it.
- A task found only in `TASKS.md`: flag it as potentially stale.
- A task completed externally but still in the Active section: offer to mark it done.

Claude is told to present the resulting diff, and you decide what gets added or completed.